The "impossible, not tedious" test in Anthropic's guide on Zero Trust for AI agents asks whether a security control makes an attack impossible or just tedious. According to the guide, the controls that survive the test share a pattern. It lists hardware-bound credentials, expiring tokens, cryptographic identity, and network paths that do not exist rather than paths that are merely inconvenient.